# Design note: what the executor and advisor do not share

The advisor tool (beta, `advisor_20260301` on the Messages API) puts two models in one request: an executor that carries out the task and an advisor that supplies a plan or course correction. Several settings that look request-wide cover just one of them.

**Output limits.** The request's top-level `max_tokens` bounds executor output only. Advisor output is capped separately, by a `max_tokens` value on the advisor tool definition.

**Task budgets.** A task budget applied to the executor is not consumed by the advisor's tokens.

**Priority Tier.** Commitments are held model by model. For advisor calls to run at Priority Tier, your organization needs a commitment on the advisor model itself, whatever it holds for the executor.

**Prompt caching.** Two independent layers exist. On the executor side, the `advisor_tool_result` block can be cached like any other content block, so a `cache_control` breakpoint set after it in a later request gets a hit. It makes no difference whether your client received the result as `text` or as `encrypted_content`, because the executor's prompt holds the plaintext advice in both cases.

The advisor side caches the advisor's own transcript across calls in the same conversation. You turn it on with `caching` on the tool definition, shown here in Python:

```python
tools = [
    {
        "type": "advisor_20260301",
        "name": "advisor",
        "model": "claude-opus-5-6",
        "caching": {"type": "ephemeral", "ttl": "5m"},
    }
]
```

Decide on that setting before the conversation starts and keep it fixed. Switching it off and on midway causes cache misses, and every switch edits `tools`, which can make the next request fail with a 400 error.